# Upgrade checklist: TypeScript Claude Agent SDK, 0.3.265 to 0.3.274

These changes can affect existing code that runs Claude Code sessions through the SDK. Check each one against your application.

- [ ] **System prompt edits (0.3.267).** Recording of `systemPrompt` became the default for custom prompts and appends. A mid-session change now waits for the next compaction. Code that depends on per-request rendering needs `snapshot: false`.

- [ ] **Task-tracking tools (0.3.268).** TaskCreate, TaskGet, TaskUpdate, TaskList and TodoWrite stayed default tools only on Claude 3.x, Opus 4.0–4.7, Sonnet 4.0–4.6 and Haiku 4.5. On any other model, list them in `tools` or `allowedTools`:

```ts
allowedTools: ["TaskCreate", "TaskGet", "TaskUpdate", "TaskList", "TodoWrite"]
```

- [ ] **Plan mode (0.3.269).** Setting `allowDangerouslySkipPermissions` stopped keeping plan-mode writes away from `canUseTool`, the host's permission callback. The flag's only remaining effect is to enable switching to `bypassPermissions` later. Confirm that the callback handles those writes.

- [ ] **Monitor input type (0.3.271).** `persistent` was removed from the `MonitorInput` tool type, so delete references to it.

- [ ] **Subagent instructions (0.3.271).** `AgentDefinition`, used in the `agents` option, gained the optional `omitClaudeMd`. It lets a subagent run without the user, project and local CLAUDE.md files. Managed policy files load regardless.

- [ ] **Background tasks (0.3.274).** Queued completions began to share a single model call. The host still receives one `result` per completion, and only the last has content. The others are empty and report `num_turns: 0`.